**Fallback worked in my prototype, then stopped once I moved to message threads and strict tools. Related?**

It could be either change. Server-side fallback, the Claude API beta (`server-side-fallback-2026-07-01`) that retries a refused request on another model, has a limitation tied to each.

For a request on a message thread, the API might skip a fallback model. If you want the request to fall back to a model that was skipped, leave the thread out and send the full conversation instead.

Schemas are the second suspect. Among requests that carry a schema, through structured outputs or strict tool use, certain cases get no fallback at all, so the refusal is what comes back.

`usage.iterations` lists each model that ran, which shows you whether a fallback model was ever tried.